To try things quickly, a solo developer plans to let Claude click around on his everyday laptop, where his email, a dozen web pages and his project folders are all open. The job is only to export invoices from an old accounting app.

That setup is the wrong one for computer use, the Messages API feature in which Claude views screenshots and requests clicks and typing that the developer's program performs. Claude acts on whatever is on the screen. Text in a web page or an image can override the developer's instructions or lead Claude into mistakes. To limit how much harm one wrong action can do, the desktop should run in a dedicated container or virtual machine that holds only what the task needs. Here that means the accounting app and the invoice data, and nothing else from the laptop.